**We just closed an acquisition and I was handed the other company's revenue workbook. It has a bunch of tabs, and whoever built it is gone. Can Claude help me make sense of it?**

Yes, Claude in Excel can explain workbooks you didn't build. A multi-tab ASC 606 revenue recognition model acquired in a transaction, or inherited during an audit, is a typical case. Open the workbook, bring up the Claude sidebar in Excel and ask it how the tabs connect. Claude reads every sheet first and then maps the structure for you: how the schedules tie together, where the data flows, and what feeds into what. With that full context in place, you can ask follow-up questions about the model in the same conversation.